# Design note: caching endpoint verification in MCP Events

Under the Model Context Protocol (MCP) Events extension (SEP-3415, created 2026-10-05, status Final), a server may not deliver webhooks to a callback URL until the endpoint's intent is confirmed. Otherwise an attacker could subscribe a victim's URL and flood it. This note explains how the confirmation is remembered and constrained.

**Cache key.** Verification is stored per `(principal, url)`, where the principal is the authorized MCP identity that subscribes. A successful challenge handshake, an allowlist hit or a match in the receiver's well-known document covers all of that principal's subscriptions to that URL, through refreshes and across different `arguments`. Since `arguments` is not in the key, changing it cannot multiply verification POSTs aimed at a victim. Since the principal is in the key, one principal's success never excuses another from the challenge.

**Lifetime.** The cache is in-memory soft state scoped by a TTL, like the subscription itself. A restarted server verifies again at the next subscribe. No-expiry subscriptions that are persisted across restarts are the exception: their verification status MUST be persisted with them, because they resume delivery without a resubscribe and no later handshake occurs.

**Outbound request.** The verification POST MUST take the same path, hardened against server-side request forgery (SSRF), as deliveries: IP validation at delivery time and no redirects. It SHOULD be rate-limited per destination host.

**What the client sees.** Raw endpoint responses are never exposed, and verification failures surface through the `lastError` category `challenge_failed`. From `events/subscribe`, a reachable endpoint that does not echo the nonce produces `CallbackEndpointError` with `data.reason: "challenge_failed"`, while an unreachable one produces that error with `connection_refused`, `timeout` or `tls_error`.